# Worked Example: Changing the Workspaces on a Claude API Federation Rule

An administrator wants to add one workspace to an existing federation rule and take another one off. Federation rules are the Claude API's workload identity federation resources under `/v1/organizations/federation_rules`.

The administrator already holds an Admin API key, but it cannot be used here. No federation rule endpoint accepts Admin API keys, and every one of them requires an OAuth access token scoped to `org:admin`. A workload identity federation rule can supply such a token. This administrator takes the other route and logs in:

```
ant auth login --scope org:admin
```

With the token in hand, the administrator lists the workspaces that the rule has now:

```
GET /v1/organizations/federation_rules/{federation_rule_id}/workspaces
```

Adding the new workspace uses the same path with POST:

```
POST /v1/organizations/federation_rules/{federation_rule_id}/workspaces
```

Removing the other workspace takes DELETE, with that workspace's ID added at the end of the path:

```
DELETE /v1/organizations/federation_rules/{federation_rule_id}/workspaces/{workspace_id}
```

Repeating the GET request lists the rule's workspaces again after the two changes. All four requests need the `org:admin` OAuth access token.

Different IDs appear in work on federation rules, and they should be kept apart. In these paths, `{federation_rule_id}` identifies the rule and `{workspace_id}` identifies the workspace being removed. A service account ID is a third kind. It belongs to the `ServiceAccountTarget` object, which binds to a fixed service account by its ID.